# Migration notes: from a laptop prototype to a deployed browser agent

A prototype of Claude's browser use tool (`browser_toolset_20260801` on the Messages API) might start by driving the browser on a developer's laptop. The tool is client-side: your executor, the code that performs Claude's calls, operates the browser in your environment. Four things should change before deployment.

| Prototype | Deployment |
| --- | --- |
| Browser and executor run on the laptop | Both run in a dedicated container or virtual machine with minimal privileges |
| Everyday profile with saved logins | Fresh profile holding no credentials |
| Any host is reachable | Domain allowlist, enforced at the network layer and re-checked in the `navigate` handler after redirects |
| Local files and the office network are in reach | No access to sensitive filesystems or internal networks |

**Address ranges.** Block loopback, link-local, and private ranges unless the task needs them.

**Neighboring tools.** Any tool that runs alongside the browser gets the same isolation.

**Logins.** The prototype may have relied on the developer's own session. If the task can't avoid being logged in, create a dedicated low-privilege account for it, and keep a human confirming every action that changes the account. Isolating Claude from sensitive data and actions limits how far a prompt injection (manipulative text planted on a page) can reach.

**Network identity.** Sites see the network identity of whatever machine hosts the executor. After the move, they see the container's or virtual machine's identity instead of the laptop's. The path to Anthropic works as before: the Claude API receives page content only through the tool results you return.

The browser use tool isn't currently available in Claude Managed Agents.